Customers photograph a half-built bookshelf, and a furniture-assembly helper on the Claude API draws the next step. Its developer lists both files in a spreadsheet beside the eval, and matching them to conversations is tedious.

The report from the `/claude-api hillclimb` workflow has two places for an `attachments` list, chosen by direction. Input artifacts belong on the case's row in `results.jsonl`, the per-case results file, and the full viewer shows them above the first user turn:

```json
"attachments": [{"kind":"image","ref":"baseline/inputs/shelf_8.png","alt":"customer photo"}]
```

Output artifacts belong on the trace turn that produced them, and the full viewer shows them below that turn:

```json
{"role":"assistant","content":"...","attachments":[{"kind":"svg","ref":"v1/out/shelf_8.svg"}]}
```

Both `ref` paths are relative to the flow root, the directory holding `baseline/` and `v1/`. The lite report renders neither file. It links each trace file, and reviewers open the referenced paths themselves.